Seven items are gathered when a matter is opened in Anthropic's corporate-legal plugin from claude-for-legal: client, one or more counterparties, matter type, confidentiality level, key facts, overrides and related matters. Key facts take 2–5 sentences on the subject, the stakeholders and the stakes. Overrides are departures from the practice playbook for this matter, such as "client requires 24-month LoL cap not 12". Related matters are given by slug. This intake interview belongs to the command `/corporate-legal:matter-workspace new <slug>`.